**Letting Claude change things in Infor makes me nervous. What would that look like in practice with Infor's plugin, and what limits it?**

Anthropic gave an illustrative example in its November 12, 2026 announcement of Claude for Manufacturing. Suppose a steel shipment slips by two weeks. A buyer using Infor's own plugin can ask Claude which customer orders are affected and how much steel other sites have. Once the buyer approves, Claude can release a purchase order to another supplier and reschedule the affected production in Infor.

Two limits appear in that example. The changes come only after the buyer's approval, and Claude's access follows the buyer's Infor permissions.